A fourth-grade reading teacher has a finished comprehension lesson and ten spare minutes. She suspects it could be improved for her class but has no idea what is worth requesting.

Anthropic's `k12-lesson-plan-creation` skill puts the work of suggesting on Claude. The closing message of every output turn must offer 3–4 high-leverage, specific iteration options, meaning concrete next changes customized to the subject and topic. Claude is told not to write "let me know if you want changes", which the skill calls a non-offer. Its example for a 3–5 ELA (English language arts) reading comprehension lesson is: "Would you like to (1) add more scaffolds for English learners, (2) differentiate by proficiency level, or (3) adapt to be specific to your state standards?" These options come last in the message, after the question about satisfaction with the documents.